# Decision guide: what to stream while Claude thinks

The thinking configuration of a Claude API request has a `display` field that controls what is streamed while the model is thinking. It offers three kinds of behavior, and the interface being built usually points to one of them.

| Behavior | What the user receives during thinking | Typical fit | Caveat |
|---|---|---|---|
| Nothing readable | No readable thinking content | Cases where the final text starting sooner matters most | Thinking is not shortened |
| Readable summary | A summary of the thinking | Chat UI | Some models deliver it only once thinking ends |
| Progress notes | Short notes written between tool calls | Agent UI | Only some models write them |

**Is the product a chat interface?** Consider the summary. Confirm its timing on the model in use, since a summary that is sent only at the end of thinking covers no part of the wait.

**Is it an agent that calls tools?** Consider progress notes, the brief remarks that certain Claude models produce between one tool call and the next.

**Is the start of the answer the thing to bring forward?** Consider streaming nothing readable. The model still does all of its thinking; the only part that can begin earlier is the text that follows it.

**Does none of these fill the silence well?** The application can cover the gap itself. A status line that names the tool now running works on a screen, and a voice product can speak a short holding phrase when a tool call starts.

Check which `display` values the chosen model accepts, and its default, before changing the setting.